# Worked example: a Code session in Claude Desktop v1.15200.0

Priya builds a web dashboard in the Code part of Claude Desktop. She was on v1.15200.0 (2026-06-23), which included changes from two earlier June releases.

She began at the model picker. Since v1.13576.0 (2026-06-16), it had shown the three headline models at the top level, each model with a capability description, while older models and context-size variants sat under "More models". One entry appeared disabled because it was currently unavailable; that release had introduced this state in place of a failure on selection. Another carried a badge and could not be selected, which was how v1.14271.0 (2026-06-18) presented restricted models. That release also made the picker reflect her organization's allowed default model.

Claude then asked her several multiple-choice questions. They appeared in the inline card that v1.15200.0 added. Priya picked an option, stepped through each question, and her choices went to Claude as a single reply.

While Claude edited a CSV file and a Markdown file, the file viewer refreshed both automatically, and a demo video played inline. She opened the preview of her dev server from the Background tasks panel and later stopped the server there. These behaviors all dated from v1.13576.0.

Before finishing she looked for the included-runs indicator for her routines and found none. v1.14271.0 had removed it when routines began counting against regular usage limits instead of a separate daily included-run limit.

Finally she cleared out an old Cowork session from the sidebar. Deleting Cowork sessions from the sidebar, recents and Spaces views was new in v1.15200.0.